"Video shows black screen" is an entry in the Zoom plugin's "Common Issues" guide for the Zoom Video SDK on Windows. It names three possible causes: a camera that wasn't started, a wrong HWND (window handle), and a subscription that failed silently. The matching fixes are to call `startVideo()`, confirm the window is valid and visible, and compare the result of `subscribeWithView` with `ZoomVideoSDKErrors_Success`.

```cpp
// 1. Start your camera
sdk->getVideoHelper()->startVideo();

// 2. Verify HWND is valid and visible
HWND hwnd = CreateWindow(...);
ShowWindow(hwnd, SW_SHOW);

// 3. Check subscribe return value
ZoomVideoSDKErrors err = canvas->subscribeWithView(hwnd, ...);
if (err != ZoomVideoSDKErrors_Success) {
    std::cout << "Subscribe failed: " << err << std::endl;
}
```